# The boundaries of HIPAA readiness on the Claude API

HIPAA readiness is Anthropic's arrangement for organizations that handle protected health information (PHI). With a signed Business Associate Agreement (BAA) and a HIPAA-enabled organization, eligible features of the Claude API (`api.anthropic.com`) can process PHI. Several products, platforms and features fall outside the arrangement.

**Anthropic products.** The consumer plans (Claude Free, Pro, Max, and Ultra) are excluded, and so is Claude Code. The Claude Console has a split role: an organization may use Console settings to turn HIPAA readiness on, but processing PHI through the Console interface is not covered.

**Systems run by others.** Amazon Bedrock and Claude Models on Google Cloud (Google managed) are partner-operated platforms, where the cloud provider is the data processor. Their own compliance documentation is the place to look. The Google-managed offering differs from Claude Models on Google Cloud (Anthropic managed), where HIPAA readiness does apply to the eligible features that the platform supports. Third-party integrations are also excluded, which means any data processed by external tools or services connected to your application.

**Enterprise Frontier Safeguards (EFS).** EFS is a separate data handling arrangement, and EFS ZDR (its zero data retention form) is in beta. EFS is not a HIPAA-eligible service and your BAA does not cover it. PHI must not be sent to a workspace that uses EFS.

**Beta features.** A feature in beta is generally outside the BAA. The exception is a beta feature that Anthropic's feature eligibility table, which lists the API features each data arrangement covers, explicitly marks as eligible.

**Flagged content and legal holds.** These fall under retention rules that apply regardless of arrangement, so HIPAA readiness does not cover them either.